**A strict tool call validates but has a truncated value**

*We validate every Claude tool call against its schema before running it. One passed, yet an argument was clearly incomplete. Doesn't schema-valid mean finished?*

It doesn't. With strict tool use on the Claude API (`strict: true` on a tool), a response can keep a cut-off call as long as that call matches its schema. This can happen when generation ends at a stop sequence, at a refusal, or at the context window limit. A value inside such a call can be incomplete even though validation passes.

Your schema check can't tell you whether the call was finished. Use the stop reason for that, and execute tools only when `stop_reason` is `tool_use`.